**Your wording is yours to revise; token limits and history are not**

Preparing for a model upgrade on Claude Managed Agents (beta) splits into text you wrote and mechanics the service runs. The mechanics are `max_tokens`, `thinking` and the conversation history, which Managed Agents handles, so leave them alone. The text you wrote covers the system prompt, the agent's skills and your outgoing messages, and each deserves a review before the agent is updated. Draft those revisions from the prompting guide of the model you are moving to.